A public library's interlibrary loan agent checks partner catalogs one title at a time. Expecting ten checks for a ten-book reading list, the developer wrote a client that keeps its replies until all ten requests have appeared. Sometimes fewer show up, and the client sits there.

Holding replies is unsafe in a Claude Managed Agents session (beta, header `managed-agents-2026-04-01`) with async tools, the setting that lets the agent work while tool calls run. The server can hold back a call until the client has answered others, so the missing requests may depend on the very replies being kept.

The client should handle each allowed `agent.custom_tool_use` event when it arrives and send its `user.custom_tool_result` as soon as that catalog check completes, without waiting for more calls. Results for these calls can be sent in any order while the session is `running`.